An operations lead at a marketing agency keeps an inventory of the tools her team adds to Claude. A colleague has asked for a prospecting plugin, and she needs one line for her spreadsheet: which outside service does it talk to?

The plugin is Enginy, listed in the Claude marketplace for finding B2B prospects, enriching contacts and previewing personalized campaigns. Under "What's included", its listing shows a connector, the component that links Claude to an outside service. The connector is also named Enginy, and it connects to this address:

```
openapi.enginy.ai
```

She records the plugin name, the connector name and that host. The connector is listed separately from the plugin's six skills, such as build-targeted-lead-list and campaign-performance-analyzer, so her inventory entry notes one connector plus the skills that come with it.